**Worked example: how many shared Markdown and React artifacts were created?**

An administrator wants to know how many Markdown or React artifacts created on September 1, 2026 have been shared. The Claude API's Get Artifact Activity endpoint answers this with three `filter[]` entries in `dimension:value` form:

```bash
curl -G https://api.anthropic.com/v1/organizations/analytics/artifacts \
    -H 'anthropic-version: 2026-10-21' \
    -H "Authorization: Bearer $ANTHROPIC_API_KEY" \
    -d 'date=2026-09-01' \
    -d 'filter[]=artifact_type:text/markdown' \
    -d 'filter[]=artifact_type:application/vnd.ant.react' \
    -d 'filter[]=is_shared:true'
```

The two `artifact_type` entries share a dimension, so they are joined by OR. The `is_shared` entry is a different dimension and is joined by AND. The query reads as (Markdown OR React) AND shared, and it uses three of the 100 entries allowed. It could be narrowed further by `product`, `rbac_group_id` or a tagged `user_id`; a dimension outside these five returns 400.

No `limit` is set. That parameter caps rows at a value from 1 to 1000 and defaults to 100, but it serves as a page size only when `group_by[]` multiplies the result. This ungrouped query returns in full.

Every row in `data` names its bucket with `artifact_type` and `is_shared`, then gives `artifacts_created_count`, `distinct_user_count` and `published_artifacts_created_count`. The administrator adds up `artifacts_created_count` to get the answer, and reads `distinct_user_count` to see how many different people created the artifacts in each bucket.

A value of `true` for `is_shared` means the artifacts have been shared at some time. Had the query targeted Claude Code or Cowork artifacts, shared would mean that anyone besides the creator may open them: named members, the entire organization, or anyone holding the link.